A podcast studio's production tool writes one-line episode blurbs and also untangles multi-guest recording schedules. To keep the bill down, the developer is about to wire in a second model for the blurbs, with its own prompts and tests.

Effort on Claude Platform may spare that work. It controls how many tokens Claude spends on a response, trading depth for speed and cost while staying on one model. It also governs how readily and how deeply Claude uses thinking, the reasoning it can do before answering, and all thinking is billed as output tokens.

She lowers effort for blurbs, which are routine and should be fast and cheap, and raises it for schedules if the answers come back shallow. Lower effort is also one remedy when long thinking uses all of `max_tokens` before the answer starts. In Managed Agents, effort is set on the agent's model.